**Giving Claude a role or goal in an API request**

To tell Claude what role to take, what goal to pursue or what background to keep in mind, a request to the beta Messages API includes a system prompt. Two formats are accepted for it: an array of text blocks or a plain string. It is sent in the request body through the optional parameter named `system`.

```json
"system": "Your goal is to explain LLMs in plain English.",
"messages": [{"role": "user", "content": "Hello there."}]
```